Adding or revoking a certificate authority (CA) on a Claude Enterprise MCP tunnel is a power that comes with one particular token. An Owner creates that token only if the engineer isn't supplying their own certificates. It lasts 1 day by default, can be set to 7 days with **Expires in**, and is visible a single time. This is the setup token, created from **Setup tokens** > **Create setup token**.